Procurement at a bicycle-rental chain buys everything through a cloud provider, so its maintenance-log summarizer reaches Claude on a cloud platform. A new hire has found steps for covering an entire app with one approved identity and is ready to start creating it this afternoon.

He should hold off and send a message first. Those steps describe the whole-application user profile for Enterprise Frontier Safeguards (EFS), in which one profile covers everything when you answer No to the question about your end users and hold the key and bucket. That path is for Claude Platform.

A customer on a cloud platform asks its account team before creating any user profiles. The similar name makes no exception: Claude Platform on AWS counts as a cloud platform here. The EFS availability documentation says where to start on each platform.